The `ask` branch of a Claude Managed Agents event loop handles tool calls that paused for a decision, which Go code detects by comparing `EvaluatedPermission` with `anthropic.BetaManagedAgentsAgentEvaluatedPermissionAsk`. That branch stays in place when the loop runs beside the Go SDK's session tool runner, because the runner sends no confirmations. The loop confirms or denies the call and leaves running the custom tool to the runner.

```go
current := stream.Current()
if current.EvaluatedPermission == anthropic.BetaManagedAgentsAgentEvaluatedPermissionAsk {
    // send OfUserToolConfirmation with allow or deny; the runner executes allowed calls
}
```